**Design note: creating a team's Claude CMEK key in AWS KMS**

The team will protect a Claude Platform workspace with a customer-managed encryption key (CMEK) held in AWS KMS. Access is defined in one JSON key policy, saved as `key-policy.json`, which gives the team's AWS account admin control and gives Anthropic's IAM role the access it needs.

The primary method is the AWS CLI, with `<REGION>` replaced by the key's region:

```bash
aws kms create-key \
  --region <REGION> \
  --description "Anthropic CMEK" \
  --key-usage ENCRYPT_DECRYPT \
  --policy file://key-policy.json
```

Its output includes `KeyMetadata.Arn`, the key ARN that is handed to whoever adds the key in Claude.

The console wizard (**Customer managed keys**, then **Create key**) is the alternative. It must be set to a Symmetric key for Encrypt and decrypt, with KMS as the key material origin and Single-Region key as regionality, plus an alias like `anthropic-cmek`. Key administrators, key users and **Other AWS accounts** stay empty since the policy grants that access, and the wizard's policy is fully replaced at **Edit key policy**.

Claude Code offers a third route, through `/claude-api help me configure a customer-managed encryption key with AWS KMS`.

Reusing an existing KMS key was also possible by swapping its policy, with one extra statement required had it already protected Claude data. Limiting the key to specific workspaces, done by listing compartment IDs, is available too.

For monitoring, every check of the key in Claude writes four expected access-denied errors to AWS CloudTrail, which the team will filter out.